Approvals in a conference-sponsorship manager go out as chat messages with Allow and Deny buttons, and each button can carry only a small payload. Several helper agents raise requests, so the developer wondered how much origin information to pack in.

With Claude Managed Agents (beta), the tool-use ID is what routes the answer. A subagent's request is cross-posted to the primary thread with a `session_thread_id` naming its origin, but that value is not sent back. An approval is a `user.tool_confirmation` carrying `tool_use_id`, and a custom tool's output is a `user.custom_tool_result` carrying `custom_tool_use_id`. The server uses that ID to reach the right thread. In Python, where `event` is the tool-use event:

```python
client.beta.sessions.events.send(session.id, events=[{
    "type": "user.tool_confirmation",
    "tool_use_id": event.id,
    "result": "allow",
}])
```

The `session_thread_id` remains useful for showing the approver which helper is asking.